**Q: Date filters on the compliance review case list? And why did I get a case older than my cutoff?**

List Review Cases (`GET /v1/compliance/review/cases`, beta, Claude API) accepts eight date-time query parameters. Four apply to when Anthropic sent the case: `created_at[gt]` (after), `created_at[gte]` (at or after), `created_at[lt]` (before) and `created_at[lte]` (at or before). The other four apply to when the case last changed: `updated_at[gt]`, `updated_at[gte]`, `updated_at[lt]` and `updated_at[lte]`, with the same comparisons.

If your cutoff was `updated_at[gte]`, the older case is expected. That filter deliberately also returns cases slightly older than the time you give, so that a sync misses no change. When syncing, match results by `id` so a case you have already read isn't stored twice.